**I named my agent "Coding Assistant" and my environment "my-dev-env". Are those names what a Claude Managed Agents session refers to in Rust?**

The session takes their IDs. Creating an agent or an environment returns an object with an `id`, and those two values are what you pass to `SessionCreateParams::builder()` in the Anthropic Rust SDK: the agent's ID goes to `.agent(...)` and the environment's ID goes to `.environment_id(...)`.

```rust
let params = SessionCreateParams::builder()
    .agent(&agent_id)
    .environment_id(&environment_id)
    .build();
let session = client.beta().sessions().create(params).await?;
```

Both resources have to exist before this beta call runs. Agents are persistent, so create an agent once, store its ID and reference that ID for each session.